A research plan should provide for regular strategic evaluation and not only for execution, and one checkpoint in the Bio-Research plugin's scientific-problem-selection workflow asks the researcher whether that planning has been done. The phase ending in this question produces a protocol for correcting course, a schedule for what it calls Level 2 evaluations, criteria for the decision at every branch, and a visual decision tree. That phase of Anthropic's workflow is Skill 5, Decision Tree Planning.